When an integration has to go beyond the Activity Feed and retrieve Compliance API content or directory data, such as projects, sessions, or users, a Console Admin API key is the wrong choice. Full access also covers chats, files, organization metadata, organization settings, and the feed itself, and it comes from a Compliance Access Key created in claude.ai. This route is closed to Claude Console organizations that have no parent organization: these standalone organizations can't create that key and therefore can't use the content endpoints.